An internal organization for Enterprise Frontier Safeguards (EFS, in beta) is the separate organization for a company's staff use of Claude. When it was created in the Verification Portal, it needs credits of its own or a contract before it can send requests. If the company also uses US-only inference, each workspace in that organization should be checked for the setting before any requests go out.